Grace, on call for a media company's automation, sees a job fail overnight with status 403 one week and 409 the next while changing the add-ons on a Claude Tag setup. She wants her alert to name the cause each time.

The job uses Update Bundle Plugins (`POST /v1/organizations/claude_tag/bundles/{bundle_id}/plugins`), the beta Claude API method for replacing the Plugins a Bundle holds. It puts a specific code in `error.details.error_code`. With HTTP 403, the code is one of five:

- `api_key_scope_missing`
- `claude_tag_writes_not_enabled`
- `compliance_configuration_restricted`
- `organization_level_scoped_api_key_required`
- `remote_sessions_not_enabled`

With HTTP 409, the endpoint's one code is `slack_channel_set_up_settings_conflict`. Grace adds the status and the `error_code` value to the alert text, and handles responses outside this list separately, since the method can also return the Claude API's general HTTP errors.